Comparing liability-cap positions across the last five vendor matters requires opening several matter folders, which Anthropic's corporate-legal plugin (claude-for-legal repository) allows only when two things are true. The user must explicitly ask for the cross-matter view, and a flag in the practice-level CLAUDE.md must be enabled. Without an explicit request, the matter-workspace skill has skills load the active matter alone, even with the flag enabled. That flag is `Cross-matter context:`, and the enabling value is `on`.